**Q: "Fiduciary-Grade AI™": whose term, and meaning what?**

The term belongs to Thomson Reuters, which uses it to describe its approach to AI for professionals. As defined in Anthropic's July 8, 2026 article about the company, Fiduciary-Grade AI™ has three ingredients: it is grounded in authoritative content, shaped by deep domain expertise, and embedded directly into professional workflows. The stated purpose is that outputs are transparent, verifiable and defensible when the stakes are high. Those ingredients match the three advantages the article says Thomson Reuters brings to professional AI and that general-purpose systems cannot easily replicate: authoritative content, deep domain expertise and workflow integration.